Operation logs, call charges and past call metrics for Zoom Phone are retrieved with Get operation logs report, Get call charges usage report and List past call metrics. Billing accounts have two related APIs, List billing accounts and Get billing account details. The classic scopes reference in the partner-built Zoom plugin of Anthropic's knowledge-work-plugins repository associates all five with the Zoom OAuth scope `phone:master`, which applies to sub accounts.